**Q: Quick way to test my browser driver without calling Claude?**

Build a `BetaToolUseBlock` by hand and pass it to `toolResult()` on your driver instance. No API request is involved. With the beta browser toolset (`browser_toolset_20260801`) in the Anthropic TypeScript SDK, where `browser` is your subclass of `BetaAbstractBrowserToolset20260801`, it looks like this:

```ts
await browser.toolResult({
  type: 'tool_use',
  id: 'toolu_1',
  toolset_name: 'browser',
  name: 'navigate',
  input: { url: 'example.com' },
});
```

This path also runs your policies and your `confirm` callback, so you exercise the approval logic along with the member method. A refusal or failure comes back as an `is_error` result.